**Q: I've always understood that chopping documents into small pieces is the right way to do RAG with Claude. Is there any downside?**

There is one. In traditional Retrieval Augmented Generation (RAG), where Claude answers using content retrieved from your documents, those documents are typically split into smaller pieces called chunks so that retrieval is efficient. For many applications this works well, so your understanding is partly right.

The weakness appears when an individual chunk doesn't carry enough context on its own. A chunk separated from the rest of its document can lack the information needed to retrieve it accurately. The Claude Cookbook guide "Enhancing RAG with contextual retrieval" addresses this problem with Contextual Embeddings, which add relevant context to each chunk before it is embedded.